**Earlier education, live conversations and events**

Educating customers earlier in the buying journey, holding more live conversations and attending events in person came to take up most of the Anthropic sales team's time and energy, Carl Johnson reported in September 2026. He also noted that many of Anthropic's new self-serve Enterprise customers had a chat before purchasing, and that the ones who had it understood their purchase better. Johnson, an Anthropic sales development leader, connected both changes to the buying agent built on Claude Managed Agents.